**bedrock-runtime + Claude + images: what are the constraints?**

On Amazon Bedrock (bedrock-runtime), you send images to Claude through the Messages API, and all Claude models support them. Plan around three restrictions:

- **Source type:** base64 only. The image bytes are encoded as text and embedded in the request body; URL references and Files API `file_id` references aren't accepted.
- **Size of one image:** at most 5 MB, measured on the base64-encoded data.
- **Size of the request:** the total allowed is lower, so several images that each pass the 5 MB check can still add up to too much.

Resizing or cropping large images before you encode them helps with both size limits.